Salesforce in Claude bundles 37 sales skills, all built by Salesforce. The skills cover sales workflows such as renewal prep, QBR decks, pipeline coverage, and meeting follow-up. They arrive as part of the plugin, which brings an organization's Salesforce data and workflows into Claude and is available in beta on all paid Claude plans for organizations that Salesforce approves through its beta sign-up.